Repeated requests to review background tasks at an unchanging interval, arriving at the end of turns while a goal waits, point to an older Claude Code release. Before v2.1.239, the lengthening schedule, in which each wait doubles up to four times the first interval, applied just to check-ins that Claude Code started while the session was idle. Those handed over when a turn ended came back at the first interval every time. From v2.1.239 on, both kinds of `/goal` check-in back off.